`computer_toolset_20260801` is the computer use toolset that Claude Opus 5.5 needs on Claude Platform. Claude Sonnet 5.5 needs it too, on the Claude API and Google Cloud. For the current models, Claude Opus 5.6 and Claude Sonnet 5.6, the earlier `computer_20251124` tool is not supported on any platform, and Amazon Bedrock is no exception.